**Q: I heard that part of cwc-makers was copied in from another GitHub project. I believe both are Apache-2.0. Have I got that right?**

Yes, both carry the same license. The cwc-makers plugin, Anthropic's Claude Code plugin for onboarding the Code-with-Claude Makers Cardputer kit, is licensed under Apache-2.0. Its skill content is vendored, meaning copied into the plugin, from the `moremas/build-with-claude` repository, and that repository is Apache-2.0 as well.

The plugin's skills are `/m5-onboard` and `/cardputer-buddy`. `moremas/build-with-claude` is also the repository that Claude clones when you run `/maker-setup` to onboard an M5Stack Cardputer-Adv.